`system.message` events are allowed in one kind of `initial_events` list in Claude Managed Agents (beta) and not in the other. A deployment, which creates a session on each cron firing, accepts this event type. A session's own `initial_events` does not. On a deployment, the list still has to contain at least one starting event, meaning a `user.message` or a `user.define_outcome`.